Deciding who approves what in a Claude Managed Agents agent can be split by tool type. Most prebuilt tools are left to the server's judgment, which means putting `permission_policy: {type: auto}` in the prebuilt toolset's `default_config`. A tool that needs human review before it runs, say `write` in a setup where someone checks each file change, gets `always_ask`. MCP server tools keep asking as well, since `mcp_toolset` stays at its `always_ask` default.